**Server-side header validation in MCP's SEP-2243**

SEP-2243, "HTTP Header Standardization for Streamable HTTP Transport", is a Model Context Protocol (MCP) proposal created on 2026-02-04. It has reached Final status and is preserved as a historical record. Later protocol changes are not reflected in it, so the current MCP specification is the authority on requirements.

The proposal has clients copy fields from the JSON-RPC body into HTTP headers. `Mcp-Method` mirrors `method`, `Mcp-Name` mirrors `params.name` or `params.uri`, and `Mcp-Param-{Name}` mirrors a tool argument. The same data then exists in two places, and the server has to confirm that the copies agree.

That duty falls on any server that processes the message body, as opposed to simply forwarding it. Such a server MUST compare each header value with the corresponding body value, first decoding the header if it is Base64-encoded. A server MUST also reject a request whose `Mcp-Param-{Name}` headers contain invalid characters, which include carriage return, line feed, the null character and anything outside the ASCII range.

Four conditions count as validation failures:

1. A required standard header such as `Mcp-Method` or `Mcp-Name` is missing.
2. A header value differs from the value in the request body.
3. A Base64-encoded value cannot be decoded.
4. A header value contains invalid characters.

Whichever condition applies, the server MUST answer with HTTP status `400 Bad Request` and MUST return a JSON-RPC error response carrying code `-32001`. The code is named `HeaderMismatch`, and its meaning is broader than the name: it covers headers that disagree with the body as well as required headers that are missing or malformed. It falls within `-32000` to `-32099`, the range that JSON-RPC leaves for implementation-defined server errors.